**The `configure` skill of the Discord plugin**

The Discord plugin in Anthropic's claude-plugins-official GitHub repository connects a Discord bot to Claude Code through an MCP server. One of its skills, named `configure`, is user-invocable and runs as `/discord:configure`. Its job has two parts: saving the bot token and reviewing the access policy, the rules for who may reach Claude through the bot. The skill's description says it applies when a user pastes a Discord bot token, asks to configure Discord, asks "how do I set this up" or "who can reach me," or wants to check channel status.

Four tools are allowed in the skill's front matter:

```yaml
allowed-tools:
  - Read
  - Write
  - Bash(ls *)
  - Bash(mkdir *)
```

What the skill does depends on its arguments. With none, it gives status and guidance. Given a token, it saves that token. Given `clear`, it removes the token.

The plugin's state lives in two files in `~/.claude/channels/discord/`. The file `.env` holds `DISCORD_BOT_TOKEN`, and `access.json` holds the access policy. Either may be absent, because the directory might not exist until the server has run, and the skill treats a missing file as "not configured" rather than as an error. When `access.json` is missing, the defaults are in force: `dmPolicy: "pairing"` and an empty allowlist.

The two files are loaded on different schedules. The server reads `.env` once at boot, so a changed token is picked up only after a session restart or `/reload-plugins`, and the skill instructs Claude to mention this after saving. The server re-reads `access.json` on every inbound message, which means a policy change made with `/discord:access` applies immediately.